**I'm new to uv. One of my plugin's scripts does `pip install`, and the Claude plugin directory's scan objects. What do I replace it with?**

Replace it with a lockfile. For an organization with Verified status, `pip install` or `uvx` in a hook, a skill's `` !`…` `` line, or a script produces **Installs code in a way the directory can’t check**. From the plugin folder's root, run:

```bash
uv init --bare
uv add <package>==1.2.3
```

Commit `pyproject.toml` and `uv.lock`. Then launch your own script with the directory's `uv run` options, in this order:

```bash
uv run --directory ${CLAUDE_PLUGIN_ROOT} --project ${CLAUDE_PLUGIN_ROOT} --frozen --isolated --no-dev --no-build --no-config --no-python-downloads ${CLAUDE_PLUGIN_ROOT}/server.py
```

Substitute your script for `server.py`. Claude Code sets `${CLAUDE_PLUGIN_ROOT}` to the plugin's installation directory.